**I'm pretty new to Claude and I'm still on the Free plan. A friend told me I can use Claude Docs without paying for an upgrade. Was she right?**

She was. According to Anthropic's changelog entry of December 2, 2026, Claude Docs is available on six plans: Free, Pro, Max, Ultra, Team and Enterprise. Free is on that list alongside the other five. The same entry announced that people a doc is shared with can export most shared docs at any access level, and it pointed readers to the Help Center for more details about Claude Docs.